**Editing a Claude profile: fields, limits, and checks**

Claude profiles, which are in beta on Ultra plans and unavailable in Claude Mobile, can be edited after creation. Open the profile, click "Edit" or the pencil icon, change what you want, and click "Save." In some cases the route is the three dots, followed by "Edit profile."

Your plan decides which fields you can edit. A paid plan is required to add or change the name, bio, links, or collections. If Team or Enterprise is the only paid plan you have, editing may be limited to the bio and photo.

| Field | What it accepts |
|---|---|
| Name | This field is optional and takes up to 50 characters, with no @ sign. |
| Bio | The limit is 280 characters. |
| Links | There is one slot each for X, Threads, GitHub, and your website. |
| Photo | Click your picture to upload a PNG, JPEG, or WebP file of up to 10MB, or choose an avatar. |

The picture you set here is also your Claude account photo.

Your GitHub link can carry a check mark. Click "Verify" and sign in to GitHub to add it. The mark is good for 90 days, and you can verify again after that. If you change the GitHub link or remove it, the check mark goes away.

Staying within the limits is only one requirement. Anthropic also checks names, bios, links, photos, and collection names against its rules. When a message tells you that something can't be shown on your profile, try different content, and contact support if you believe the message is wrong.